Anthropic offers Claude through several interfaces, each suited to different types of tasks. For holding a conversation, getting help with writing, doing research or analysis, or creating files, the ideal choice is also the one that most people use as their main route to Claude. That interface is Claude.ai, which has associated apps for mobile and desktop.